Before adding application-timed conversation summaries to a Foundry project, answer one question: is the deployment hosted on Anthropic or on Azure? The answer sets which Claude models are listed for the beta called on-demand compaction, available through the Messages API with the `compact-2026-09-04` beta header. A model that qualifies on Microsoft Foundry (hosted on Anthropic) may be missing from Microsoft Foundry (hosted on Azure), since the Azure-hosted list is shorter. Claude Opus 5.6 is one such case.